MCP Events SDKs typically follow a preference order when an event type offers more than one delivery mode. Webhook comes first when the client has a callback endpoint, push comes next, and poll is last. The order is typical behavior, and a client can override the choice for an individual subscription. MCP Events is a Beta extension of the Model Context Protocol.